When a fork's author lacks write access, review comes before anything runs. A maintainer reads the changes, and that reading covers edits to workflow files and test scripts as well. Only then does the maintainer start the waiting workflows, all of them at once, by selecting "Approve and run". If more commits arrive, another approval can be required. These are the opening maintainer steps in CONTRIBUTING.md for Claude Code Action (anthropics/claude-code-action).